**No sampling, no truncation when inputs are reviewed**

Showing a handful of representative cases, or the opening lines of long ones, is not enough when a user checks eval inputs in the `claude-api` skill's workflow. All inputs appear whole, each labelled with its tags and its id. The id matters because the user replies in chat and names cases by it, an instruction printed on the page next to the question being answered. The custom page that does this is the inputs review page.